**Q: I've run plenty of integrations and like to know where secrets get attached. When Claude Tag calls Vercel, at what point is the token added to the request: inside the sandbox or somewhere else?**

Outside the sandbox. For the Claude Tag Vercel connector, the component that handles this is the Agent Proxy, which injects the Vercel credential at the network boundary. The credential in question is the Vercel access token that an admin enters in the "Claude's access token" field when adding the connector. It is Claude's own credential, not a person's. The connector calls Vercel's HTTP API, and its "Allowed websites" field is preset to `api.vercel.com`.